**Q: Should CLAUDE.md say anything about how we test, and if so, what?**

It should record the testing approaches that worked in your project. The claude-md-improver skill in Anthropic's CLAUDE.md Management plugin lists these among the content to add in its update guidelines, with the reason "Establishes patterns that work." The example names the helper to use for API endpoints and states a preference for factory functions over inline mocks:

```markdown
## Testing

For API endpoints: Use `supertest` with the test helper in `tests/setup.ts`
Mocking: Factory functions in `tests/factories/` (not inline mocks)
```

Both lines point to specific tools and paths. A general instruction such as "Always write tests for new features." falls under generic best practices, which the same guidelines say to leave out.